A developer of a manufacturing quality dashboard calls Claude through Microsoft Foundry and has heard colleagues mention an arrangement under which Anthropic keeps less from API calls. She wonders whether she must pick a particular hosting setup to get it, and whether it is something she can switch on herself.

The arrangement is legacy zero data retention, or Legacy ZDR. On Claude in Microsoft Foundry it is available under both hosting options, Hosted on Azure and Hosted on Anthropic, so her hosting choice doesn't rule it out. It comes with conditions: it is offered to eligible customers, it has to be requested, and the request is subject to Anthropic's approval.

She starts by contacting either her company's Anthropic account team or its Microsoft seller. Until Anthropic enables Legacy ZDR for her Azure subscription, it is off.